**Selecting a line or paragraph with the Claude beta browser toolset**

A line or paragraph of text typically becomes selected after a triple left-click, and the Claude beta Messages API's browser toolset has an action for that gesture. It can be aimed in two ways: at a coordinate in the viewport, or at an element by its reference. The action is `triple_click`, described by `BetaBrowserTripleClickInput`, while its config overrides are held in `BetaBrowserTripleClickConfig`.